**Why a "show reasoning" panel stays empty**

A developer adds a side panel meant to print the agent's reasoning during a Claude Managed Agents session, and fills it from the event that fires while the agent thinks. Nothing appears, because that event, `agent.thinking`, only signals that thinking is in progress and has no thinking content in it. The words that can be shown from the session come through another event type: the agent's text output arrives in `agent.message`.